**Q: Saved password in Claude expired. What now?**

Enter it again the next time Claude tries to sign in to that site. Saved logins let Claude sign in to websites for you in its browser, and each stored password expires 90 days after you last saved it. The site and username remain in your list after the password is gone. If you had the login set to "Always allow," the mode in which Claude can sign in without asking, check it afterward, because you may need to turn "Always allow" on again. The feature is in beta, with a gradual rollout on Pro, Max, and Ultra plans in the US.